A paralegal at a media company is asked to find the preparation notes for a letter that counsel worked up some weeks ago. She knows the kind of demand, the other party and the month, but not where the file was saved.

The `/demand-intake` skill in Anthropic's claude-for-legal litigation-legal plugin names each demand with a slug, a short identifier built from those three things:

```
[type]-[counterparty-short]-[yyyy-mm]
```

The skill confirms that the slug is unique within the demand-letters folder and writes the intake inside a folder of that name:

```
~/.claude/plugins/config/claude-for-legal/litigation-legal/demand-letters/[slug]/intake.md
```

She can look in that folder for a name starting with the demand type, such as `payment` or `cease-desist`, followed by the shortened counterparty name and the year and month. The same slug is the argument to `/litigation-legal:demand-draft [slug]` when counsel is ready to draft.